**I saw the title "When code is a commodity, what actually matters in product development" among the Code with Claude London sessions. I'm guessing the point is that writing the code wasn't the difficult bit of the projects it covers. Have I got that right?**

Yes, that matches the session's description on claude.com. It lists three real builds (a SaaS product in 10 days, a multi-city community on MCP integrations and an enterprise advisory pipeline) and says that code was the easy part. According to the same description, the hard part came down to three things: product judgment, context engineering, and knowing what to build. Context engineering here refers to deciding what information a model is given to work with. The claim is the session's own account of those three builds.